**Beta tool runner: two conditions for automatic threading**

The beta tool runner, which runs Claude's tool loop in Anthropic's SDKs, puts that loop on a message thread by default when two things are true. First, the SDK release includes the thread helper (for example Python `anthropic` 2.2.0, TypeScript `@anthropic-ai/sdk` 1.2.0 or Java 3.2.0, or later). Second, the platform supports message threads, the beta feature that stores a conversation server-side so requests carry only new messages. While the runner is on a thread, `system` and `tools` cannot change from one turn to the next.